Priya maintains a payments library and wants Claude Code to keep going until her test suite passes. She wrote a script that refuses to let Claude finish while tests fail. One afternoon Claude kept working instead of stopping, then ended the turn anyway with a warning that her script had blocked too many consecutive times.

Her script is a Stop hook. Hooks are user-defined shell commands that Claude Code runs at specific points in its lifecycle, and a Stop hook can block Claude from stopping. That power has a limit: Claude Code overrides a Stop hook after it blocks eight times in a row with no tool call from Claude in between. The warning means Priya hit this block cap. Her script should read `stop_hook_active` from its JSON input and exit early when it is `true`, or she can raise the cap with `CLAUDE_CODE_STOP_HOOK_BLOCK_CAP`.